**Q: All our LLM calls pass through an internal gateway. Does that rule out the Claude for commerce blueprint?**

No. Claude for commerce is an open-source blueprint that implements a shopping agent and a merchant agent three ways, and two of them can go through your own gateway: the Messages API runtime and the Claude Agent SDK runtime. Those same two runtimes are also what you would choose for Amazon Bedrock, Claude Models on Google Cloud (Google managed), or Microsoft Foundry, and both work directly against the Claude API as well. The third implementation, built on Claude Managed Agents, runs on the Claude API, so for gateway traffic pick one of the first two.